**Contractor for federal tax, failing a state wage/hour test**

The same proposed worker can hold up as an independent contractor under the test for one legal purpose and fall short under the test for another, such as passing for federal tax while failing a state wage/hour test. A divergence of this kind has to be stated outright in the analysis, together with the controlling purpose and the controlling jurisdiction. That rule is given to Claude in Step 4 of the worker-classification skill, part of the employment-legal plugin in Anthropic's claude-for-legal repository.